A single value under `HKLM\SOFTWARE\Policies\Claude` is enough to make Claude Desktop on Windows disregard everything in `HKEY_CURRENT_USER`. Splitting a Claude for Government configuration between the machine hive and the user hive therefore leaves the user-hive values without effect. Administrators avoid this by writing each policy value to one hive, namely the hive that holds `bootstrapUrl`, the address that connects the app to Claude for Government.